After you rotate a secret that the beta Anthropic Terraform provider passes through a write-only argument, supplying the new secret is only part of the job. Terraform has no way to notice the change, since write-only values stay out of state and secrets never come back from the API. To get the new value sent, also change the companion argument whose name ends in `_wo_version`. For `token_wo`, that companion is `token_wo_version`.

```hcl
token_wo         = var.rotated_token
token_wo_version = var.rotation_marker # change on rotation
```